Moving an application that relies on automatic context summaries from Claude Models on Google Cloud (Google managed) to the Anthropic-hosted Microsoft Foundry option loses no model coverage for that feature. Both list the same 17 models: versions 5.2, 5.1 and 5 of Claude Fable and of Claude Mythos; Claude Opus 5.6, 5.5, 5, 4.8, 4.7 and 4.6; Claude Sonnet 5.6, 5.5, 5 and 4.6; and Claude Haiku 5.5. The feature in question is threshold compaction, available in beta through the Messages API on Microsoft Foundry (hosted on Anthropic).